**Q: I keep seeing "MCP" mentioned alongside Claude. What is it, in plain terms?**

MCP stands for Model Context Protocol. It is a communication layer that supplies Claude with context and tools, and it spares you from writing piles of tedious integration code to make that happen. Ordinarily, letting Claude work with an outside service means building each tool function yourself. With MCP, specialized programs called MCP Servers handle that heavy lifting, and your application connects to them. If you want Claude to answer questions about data held in GitHub, for instance, MCP is the layer through which ready-made GitHub tools become available to your application.